**I'm new to this. I listed our organizations through the Compliance API and the response says there are more. How do I get the next batch?**

Copy the `next_page` value from that response and send it as the `page` query parameter in your next call to `GET /v1/compliance/organizations`. Anthropic's Compliance API paginates this endpoint with two parameters: `limit` caps how many organizations come back, and `page` carries the token that retrieves the next page. In this request, `$NEXT_PAGE` holds the token from the previous response:

```bash
curl "https://api.anthropic.com/v1/compliance/organizations?limit=100&page=$NEXT_PAGE" \
    -H 'anthropic-version: 2026-10-21' \
    -H "Authorization: Bearer $ANTHROPIC_COMPLIANCE_API_KEY"
```

Repeat with each new token for as long as `has_more` is true.